**Q: I normally use temporary STS credentials for everything. Is that also the better choice for an AWS SigV4 connector in Claude Tag?**

Not here. Where you can, give the Claude Tag connector long-lived credentials from a dedicated IAM user. Temporary credentials from AWS STS do work with the **AWS SigV4** credential type, but they expire on their own schedule, and the connector stops working the moment they do.

Getting it running again takes a rotation, which means re-entering all three values on the form: the access key ID, the secret access key, and the session token. If you stay with STS, plan on repeating that each time the credentials expire.